A newsletter tool lets Claude send a campaign to subscribers, and the editor wants a confirmation prompt before anything is sent. The agent already runs on the SDK's automatic loop, and the developer would like to add the check without restructuring it.

Human-in-the-loop approval on the Claude Messages API is best done with the manual agentic loop, where application code runs each step. A developer who stays on the SDK tool runner (beta) should gate inside the tool's run function. The send function first asks the editor. On approval it executes; on refusal it returns a "user declined" result instead of executing, and the runner passes that result back to Claude. This approach works in every SDK with a runner: Python, TypeScript, Java, Go, Ruby, PHP and C#. Denying a call from the loop itself works only in some of them.